# Briefing for an audit reviewer: what Security posture results cannot prove

You will receive JSON from Anthropic's Compliance API, fetched with `GET /v1/compliance/organizations/{organization_id}/security_posture`. Each entry in `controls` is one security control. An automatic control is checked against a recommended value. An attestation is a person's recorded verdict on a control: Completed, Accepted risk or Failed. Avoid the following four conclusions.

**"Nobody attested, since `attestation` is `null`."** The response omits every Failed attestation, Completed attestations on automatic controls, and all attestations on information-only controls. The Activity Feed also records attestations of these omitted kinds.

**"`failed` means the setting is wrong."** It can mean that the current value misses the recommended value, but an omitted attestation can produce the same `status`, with `attestation` left `null`. No field states the kind of control. On a `failed` entry, a `null` `current_value` identifies a manual one.

**"The page and the API must agree."** When an automatic check fails, only an accepted risk in effect lifts the `rating` from `failed`. Without an attestation, `status` is `failed` or `review`, and a Failed attestation keeps the check's `status`. A Completed attestation in effect yields `failed` even where the check gives `review`. In that case the response hides the attestation while the Security posture page shows Passed.

**"The attestation was anonymous and unexplained."** `attested_by` is `null` when the key holds neither `read:compliance_user_data` nor `read:org_audit`, when the person's account is deleted or being deleted, or when the endpoint does not return who attested for the organization. Otherwise it holds `type` `user_actor` and a `user_id` that starts with `user_`. The `comment`, at most 2,000 characters, is `null` if none was saved or `comments_status` is not `available`. Of the four attestation fields, `state` can also be `null`, while `attested_at` is an RFC 3339 UTC string.